What bounds Claude's reasoning when a developer wants it to go as deep as possible? With adaptive thinking there is no token budget to set, and at the highest effort level the only cap on thinking length is `max_tokens`, the output limit of the Messages API request. A request sent with `max_tokens=16000` is bounded by that figure and nothing else. The effort level that works this way is `max`.